**Q: I saw something called AI Adoption in the Claude marketplace. What is it?**

AI Adoption is a plugin listed in the Claude marketplace at claude.com/marketplace/plugins/ai-adoption. It bundles two skills, and both work with your own Claude history. The first, token-doctor, diagnoses where your spend in Claude Code and Cowork goes and writes up its findings as a terminal report. The second, task-profile, mines those same sessions and turns them into a structured profile of the tasks you do with AI. According to the plugin's listing, the two skills answer different questions from one history: token-doctor is about spend, and task-profile is about what you do, how often, and how successfully.